**My understanding is that anything which busts the prompt cache also ruins earlier thinking blocks. So lowering effort mid-chat is risky, yes?**

Those are two separate effects. On models with preserved thinking, changing the effort level leaves thinking blocks valid, even when the change invalidates the Claude API prompt cache. The same holds for `tool_choice`, which is named `toolChoice` in the Java and PHP SDKs and `ToolChoice` in the C# and Go SDKs.

What does invalidate thinking blocks on these models is an edit to the tools, the system prompt or an earlier message. The blocks after such an edit become invalid, and sending them back can return a 400 error.